Automatic re-runs for Cowork scheduled tasks were added in Claude Desktop v1.46388.1, released 2026-09-04. They applied when a scheduled task could not reach the model at all. In that case the app ran the task again after 5, 15, and 30 minutes. One example of such a failure is a task that fires right after the computer wakes behind a VPN.